Testing with a Team or Enterprise account carries two risks: the attempt might be blocked, or the connector might be added for the whole organization. For that reason, a Free, Pro, Max, or Ultra account able to add connectors is the better choice when trying sign-up from your connector, the beta feature that offers **Continue with Claude**. To make the run produce a new account, pick an email address that your product has no account for, and work in a browser that is logged out of your product.